A hospital data engineer named Tomás has a habit: if a feature in Claude Code works for him, he assumes it is approved for patient records. His employer uses Claude Enterprise with the HIPAA configuration applied, the organization setting that brings local Claude Code and Cowork sessions under its Business Associate Agreement (BAA) with Anthropic.

His shortcut merges two separate questions. Availability tells him whether members can use a feature. Coverage tells him whether the BAA applies to it. A Claude Code or Cowork feature can be usable and still sit outside the BAA. The Claude Code extensions for VS Code and JetBrains are an example: they are available but not covered.

Before touching protected health information (PHI), Tomás should check both values for the feature. PHI belongs only in a feature marked "Covered".